Flagged messages in the Compliance API are read with an access token. The API otherwise uses two key types, the Compliance Access Key created in claude.ai or at admin.claude.com and the Console Admin API key created in the Claude Console. For this particular operation, supply an access token instead of either key.